An engineer at a theme park received a credential on Tuesday, got pulled onto a turnstile outage, and returned on Thursday to connect the ride-wait-time MCP server to claude.ai. The credential had already run out.

It was a setup token for a Claude Enterprise MCP tunnel, which lets the stack's setup component add a certificate authority (CA) to the tunnel through the beta tunnel certificate API. An Owner makes one on the tunnel's page under **Setup tokens** with **Create setup token**. It expires after 1 day unless the Owner selects 7 days under **Expires in**, which would have covered this delay. The token appears once, and its holder can add or revoke a CA on the tunnel.

Some installs need none. An engineer who brings their own server certificate or their own CA skips it, so the engineer tells the Owner whether a setup token is needed.